**The Routing Workflow: Classify, Then Answer**

The routing workflow in the Claude Cookbook notebook "Basic workflows" (December 19, 2024) makes two LLM calls for every input. The first classifies the input, explaining its reasoning before naming a route. The second answers the input using the specialist prompt stored under that route. In the Python `route()` function, `selector_prompt` is the classification prompt and `routes` maps route names to prompts, while `llm_call` and `extract_xml` are helpers imported from `util`.

```python
route_response = llm_call(selector_prompt)
route_key = extract_xml(route_response, "selection").strip().lower()
selected_prompt = routes[route_key]
return llm_call(f"{selected_prompt}\nInput: {input}")
```

This is a sample implementation that demonstrates the concept, not production code.